**Daily cap on scheduling Zoom meetings by API?**

The meeting-automation guide in the partner-built Zoom plugin for Claude, in the anthropics/knowledge-work-plugins repository, lists the Zoom REST API limit for creating or updating meetings as 100 per user per day. Create and update operations appear together in one row of the guide's rate-limit table, and the figure is stated per user. This daily limit is listed separately from the per-second limits on API calls, so a scheduling script has both to account for. The guide links Zoom's rate-limit documentation at https://developers.zoom.us/docs/api/rest/rate-limits/.